An associate checking a deck before a client meeting finds a revenue figure and needs to confirm where it came from without searching the whole spreadsheet. Decks produced under the pptx-author skill in Anthropic's financial-services repository are meant to make that check short. The skill, which writes PowerPoint files in headless agent sessions, states the rule "Every number traces to the model," where the model is the financial workbook behind the deck. When a figure comes from `./out/model.xlsx`, Claude is told to footnote the sheet and cell. The associate can read the footnote, open that sheet in the workbook, go to the named cell and compare it with the number on the slide.